**Reading `session.status_idle` for refusals**

`session.status_idle` is the event on which a Claude Managed Agents (beta) client detects a refusal. Two of its fields matter: `stop_details` (Java, PHP: `stopDetails`; C#, Go: `StopDetails`) and `stop_reason` (Java, PHP: `stopReason`; C#, Go: `StopReason`). The turn counts as refused if either one has the type `refusal`. A refusal without details can look like an ordinary end of turn. In a Python event loop:

```python
case "session.status_idle":
    refused = any(
        field and field.type == "refusal"
        for field in (event.stop_details, event.stop_reason)
    )
```